January 1, 2026 is the earliest start date for the range used to look up names of `claude_proj_` projects. Reaching further back can help when a project ID from the Usage and Cost Analytics API on Claude Platform (beta header `analytics-usage-cost-2026-08-24`) is missing from the lookup, since projects without chat activity in the requested period are omitted. Widening works only if the project had chats outside the original period. The call is Get Chat Project Usage, and the parameters to adjust are `starting_date` and `ending_date` (`startingDate` and `endingDate` in Java and PHP, `StartingDate` and `EndingDate` in C# and Go).